**Which eval inputs are worth rerunning every round?**

Some inputs in the eval of a Claude app reveal more than others. An input whose score varies between repeated runs, lies far from the median, or draws judge disagreement carries signal. An input with a guaranteed pass or a guaranteed fail adds no information between rounds. Ranking the pilot run's inputs on those three measures and retaining the highest K produces the set called the discriminating cases.